**Q: My MCP server emits `notifications/claude/channel` events without any exception, yet the Claude Code session never reacts. Wouldn't I get an error if it were rejected?**

You wouldn't. Claude Code drops channel events silently, with no error returned to your server, in two cases: the session hasn't loaded your server as a channel, or the organization policy blocks it.

Check loading first. During the research preview, custom channels aren't on the approved allowlist, so start an interactive session with the development flag, for example for a server named `webhook`:

```bash
claude --dangerously-load-development-channels server:webhook
```

Claude Code ignores that flag with `-p` or through the Agent SDK. Then check policy: the flag skips only the allowlist, the `channelsEnabled` organization policy still applies, and Team and Enterprise organizations must explicitly enable channels. Don't use the flag for channels from untrusted sources.